**How Claude asks to see a file or list a folder**

To look inside `primes.py` or find out what `src/` holds, Claude sends a `tool_use` block (its request for a tool call in the Messages API) with the location in `path`. One command covers both cases, and an optional `view_range` narrows a file read from the full text to selected lines. That command is `view`, part of the text editor tool `str_replace_based_edit_tool`, and the `command` field must hold exactly that value.

```json
{
  "type": "tool_use",
  "id": "toolu_02B19r91rw91mr917835mr9",
  "name": "str_replace_based_edit_tool",
  "input": {
    "command": "view",
    "path": "src/"
  }
}
```